**Q: Does the Claude API have any "customer pays for their own usage" option for third-party apps? I'm pricing a new product and would rather not resell tokens.**

Yes, in beta. Anthropic launched Linked billing on November 17, 2026, with the beta header `user-profiles-billing-2026-10-01`. It let your customers cover the Claude usage generated in your app through their own Claude organization.

Check eligibility before you build pricing around it: the feature worked for customers whose organization pays Anthropic directly for API usage. Customers also kept control after linking. From the Claude Console, they could put a spend cap on your app or unlink your app, so design your product with both possibilities in mind.